**Q: I only want to know how big each memory is. I figure that means switching `anthropic_beta_memories` to `view = "full"` and measuring the text?**

That isn't necessary. Every entry in the `items` of the Anthropic Terraform provider's `anthropic_beta_memories` data source exposes `content_size_bytes`, the size of the memory's content in UTF-8 bytes, and it is set regardless of `view`. The default `basic` view already gives you the size.

You need `full` only for `content` itself, which is the memory's UTF-8 text and is `null` when the response uses `view=basic`. The maximum size of that content is 100 kB (102,400 bytes).